**I assumed Asana picked its LLM vendor purely on technical performance. Is that how it went?**

No, technology was only part of the requirement. Anthropic's customer story on Asana says that in choosing a large language model (LLM), Asana needed a provider that shared its commitment to ethics, transparency and trust while also delivering cutting-edge technology. Asana partnered with Anthropic, the maker of Claude, whose commitment to ethical AI development aligned with Asana's vision, as the story tells it. Paige Costello, Head of Product for AI at Asana, put it this way: "Asana and Anthropic have pursued the same goals since the beginning."